**Q: Am I right that the Meeting Memory by Grain plugin only writes recap emails after a call?**

No, drafting emails is one item on a longer list. The Claude marketplace listing for Meeting Memory by Grain names six things that users can do with their Grain meeting recordings. They can catch up on what changed, find the source behind a claim or decision, and recover commitments. They can also prepare for meetings and spot patterns across conversations. The final item is drafting, and it covers more than email: the listing describes it as drafting "evidence-backed briefs, updates, and emails." Most of what the listing advertises therefore concerns looking back through meetings or getting ready for the next one.